**Q: Where can I find Anthropic's certifications and compliance reports? I'm evaluating Claude Desktop on 3P.**

Go to the Anthropic Trust Center at trust.anthropic.com, which is where Anthropic's certifications and compliance reports are available. The Trust Center also carries security architecture, threat-model, and data-flow documentation for Claude Desktop and for Claude Desktop on third-party (3P) mode, where inference goes through a provider you configure.

Keep in mind that Anthropic's reports are only part of the evaluation for some providers. With Google Cloud's Agent Platform or Amazon Bedrock, the compliance posture of your deployment is determined by that inference provider and the device environment you control.